A real estate agent has installed Claude Desktop and Claude in Chrome on his Mac, plus the 1Password desktop app and browser extension. He has a 1Password account and a Claude Pro plan. He just can't find where to link the two so that Claude can sign in to listing sites.

He needs to connect 1Password for Claude, a beta feature for paid plans (Pro, Max, Ultra, Team, Enterprise). With the requirements in place, there are three ways to start:

- Use the banner that Claude Desktop shows when 1Password is detected.
- Use the in-chat prompt that appears when a task needs a login.
- In Claude Desktop, go to **Settings > Connectors** (under **Customize**) and click "Connect" next to 1Password.

On Team and Enterprise plans, eligible users see these options after an Owner enables the integration for the organization.